A consultant is checking software for a table-grape exporter. The client has asked which day-to-day records, from field jobs to supplier bills, Claude could enter into the farm system on request, and wants the exact tool names.

The agri-mcp.tcit.cl connector lets Claude work inside AGRI, a cloud farm-management platform. Its listing shows ten create tools for operational records:

```
agri_create_application_orders
agri_create_budgets
agri_create_goods_issues
agri_create_goods_receipts
agri_create_harvest_tags
agri_create_invoices
agri_create_machine_tasks
agri_create_purchase_orders
agri_create_tasks
agri_create_watering_control
```

The names cover application orders, budgets, goods issues and receipts, harvest tags, invoices, machine tasks, purchase orders, tasks and watering control. The consultant can report that the client's field jobs and bills both have a create tool. She should add that agri-mcp.tcit.cl requires an AGRI account and that its actions run with the connected user's permissions.